Non-lawyers installing community skills through Anthropic's Claude for Legal are not offered an "install anyway" button; they are sent to their attorney contact. This fits a design in which the default setting is restrictive and permissive mode must be chosen explicitly. The mechanism gates four things, namely licenses, connectors, publishers and registries, and it is the allowlist of the `legal-builder-hub` plugin.